**A token limited to its creator's permissions**

Whatever a user is unable to see or change stays out of reach of the token that user creates, because the token's access matches the user's own. That rule governs personal access tokens in Claude Security, Anthropic's vulnerability scanning product. Users generate them from the product's settings, as Anthropic explained when it announced the API on October 21, 2026.